**Q: My sister gave me a Claude plan as a gift, and I was already paying for a plan before that. If I cancel now and change my mind next week, does everything go back to how it was?**

Not entirely. When you cancel a gifted Claude plan, you keep it until the gift's end date, and then your account moves to the Free plan. Resubscribing before that date doesn't change the gift, which still ends on its original date. The part that doesn't come back is the paid plan you had before the gift: it won't restart. Take that into account before cancelling if you were counting on your earlier plan picking up again after the gift.